**Q: I thought Claude Approvals could never fail in observe mode, yet my check is failing. How?**

Observe mode makes the Claude Approvals check end neutral, which GitHub counts as passing, but there are exceptions around the files that configure it.

First, a pull request that changes a policy file (such as `.claude/approvals.yml`) or a classifier file gets stricter treatment. The check can wait for one person, and that person can be the author. If the change breaks one of those files, the check fails.

Second, if the policy file on the default branch can't be used, the check fails and keeps failing until that file is fixed. See which of the two cases fits your pull request, then repair the broken file.